# Runbook for the team that routes traffic to Claude Opus 5.6

An infrastructure team that forwards Messages API requests and batch jobs for other teams can work through these items in order before it enables `claude-opus-5-6`.

1. **Confirm availability.** Verify that the platform you call offers Claude Opus 5.6. This comes first for every starting model.
2. **Register the new ID.** Change the model ID, then update each SDK, framework, or gateway in the path that has to recognize it.
3. **Fix the route for each cloud.**
   - Amazon Bedrock, from any model: check both the endpoint and the regional prefix.
   - Microsoft Foundry, from any model: create a deployment hosted on Anthropic.
   - Claude Models on Google Cloud (Google managed), from Claude Opus 4.6, 4.5, or 4.1: send requests to a global or multi-region endpoint.
4. **Meet the data retention requirement.** Claude Opus 5.6 has one, and you must satisfy it if you have ZDR (zero data retention) or call the model through a cloud platform.
5. **Keep conversations tied to accounts.** If the router spreads requests over several accounts, each conversation must stay in the account where it began, or in a linked account. This holds when the previous model was Claude Opus 5.5, 5, 4.8, 4.7, 4.6, 4.5, 4.1, or Claude Sonnet 5.
6. **Cap batch output.** Limit every batch request to 128,000 output tokens when the job comes from Claude Opus 5.5, 5, 4.8, 4.7, 4.6, Claude Sonnet 5.5, or Claude Sonnet 5.

Changing only the model ID is not enough, because a request that succeeds on the current model can return a 400 error on Claude Opus 5.6. Run the new route in a development environment before production traffic moves.